# Decision guide: bucket refused under Safety Case and Transcript storage

In Enterprise Frontier Safeguards (EFS, in beta), a workspace has two storage settings for your Amazon S3 bucket. **Sealed Safety Data storage** selects the bucket for Sealed Safety Data, and **Safety Case and Transcript storage** selects the bucket for Transcripts and Safety Cases. Work through these questions when Anthropic refuses the bucket under the second setting.

**Do the bucket's IAM roles have fixed names, such as `anthropic-efs-ingest`?** That bucket can't receive Transcripts and Safety Cases, and another attempt won't change the outcome. Don't update it with the setup file. Change to a new bucket and choose it under both settings before saving. On Claude Platform on AWS, ask your Anthropic account team before taking any step. Should the **Connect storage** dialog hand you a file with fixed role names, don't run it, and contact the account team.

**Are the role names not fixed?** Fix what the failed checks list, then save the workspace again. Three messages go to your Anthropic account team instead:

* The only failed check starts with "Another organization's External Storage".
* The bucket can't store Cases and transcripts.
* Storage can't be attached for transcripts yet.

**Does the error say that Anthropic can't check the bucket's setup, or only that workspace settings failed to update?** Confirm that the bucket remains selected under both storage settings and save again. A repeat of the error goes to your account team.

**Do you want to save only Sealed Safety Data storage?** On Claude Platform, pick **Not copied to your storage** under **Safety Case and Transcript storage** if the page offers it. If the choice is absent, contact your Anthropic account team.